Every vendor agreement a procurement lead needs reviewed lives in Box, and he is tired of opening each file to copy its text. Setup has just told him Box isn't connected.

The cold-start-interview skill in Anthropic's Commercial Counsel plugin (`commercial-legal`, in anthropics/claude-for-legal) tells Claude to explain how to connect any connector that shows as not connected. Its example for Box gives two routes:

- In Claude Cowork: Settings → Connectors → Add → Box → sign in.
- In Claude Code: add the Box MCP to your config, or use `/mcp`.

Connecting is optional. The plugin works without Box, in which case he pastes documents in rather than having them pulled. With Box connected, document pulls become automatic, which is the part he wants. Afterwards, `/commercial-legal:cold-start-interview --check-integrations` lets the plugin pick up the new connection.